A rollback script at a ski-rental company has the server's name typed in by hand, guessed from memory. The developer would prefer to look it up.

On Kubernetes, the server Deployment of self-hosted Claude Managed Agents can be found by its label. This command stores the name in `$server` and prints it:

```bash
server=$(kubectl -n cma-server get deployment -l anthropic.com/role=server -o jsonpath='{.items[*].metadata.name}')
echo "$server"
```

It searches the `cma-server` namespace for the label `anthropic.com/role=server`. When the output is empty, check that `kubectl` points to the right cluster.

Later rollback commands depend on the variable. Stopping the servers uses `deployment/$server`, and reading the migration log uses `job/$server-migrate`, so confirm the printed name before going further.